**Q: Three Slack channels ask Claude to work on the same repo, and it needs a database client installed. Do we have to explain the setup in every channel?**

No. Put it in a `CLAUDE.md` file at the repository root. For Claude Tag (Claude in Slack), that file carries one repo's conventions and setup, such as file layout, PR labels and dependencies. Anyone with write access to the repo can edit it, and it reaches any session working in that repo, from any channel.

Sessions run in a sandbox with a standard set of preinstalled tools. When the repository needs more, such as your database client or a language runtime, write the install commands in `CLAUDE.md`. Claude runs them when its work needs them.